**How to build a Claude Code skill that only you trigger**

This procedure creates a `/summarize-file` command as a Claude Code skill, a `SKILL.md` file with YAML frontmatter and Markdown instructions.

```yaml
---
name: summarize-file
description: Summarize a file in a chosen format
disable-model-invocation: true
argument-hint: "[filename] [format]"
arguments: filename format
allowed-tools: Read Grep
shell: bash
---

Repository state: !`git status`

Summarize $filename as $format.
```

1. **Keep the trigger manual.** `disable-model-invocation: true` stops Claude from loading the skill automatically; the default is `false`. The setting has two further effects. The skill is not preloaded into subagents, and it does not run when a session-scoped scheduled task fires with the skill as its prompt.
2. **Show the expected input.** The `argument-hint` text appears during autocomplete.
3. **Name the input.** `arguments` declares positional arguments for `$name` substitution, as a space-separated string or a YAML list. Names are matched to positions in order, so the first value you type fills `$filename` and the second fills `$format`.
4. **Pre-approve tools.** Once the skill is invoked, Claude may temporarily use the tools in `allowed-tools` without asking permission. Spaces, commas or a YAML list all work.
5. **Choose the shell.** `shell` accepts `bash` or `powershell` and applies to the skill's `` !`command` `` and ` ```! ` blocks, such as the `git status` line above. Left unset, it is `bash`, except on Windows without Git Bash, where it is `powershell`. A value of `powershell` sends the commands through PowerShell when the PowerShell tool is enabled.

Typing `/summarize-file notes.md bullets` then runs the skill with both names filled in.